For enterprise administrators, Claude Code's `modelOverrides` setting is a routing tool. It points each Claude model version at a specific target on the organization's cloud provider: an inference profile ARN on Amazon Bedrock, a version name on Google Cloud's Agent Platform, or a deployment name on Microsoft Foundry. Admins use this per-version routing for governance, cost allocation, or regional routing. Each entry pairs an Anthropic model ID, such as `claude-sonnet-4-6`, with the provider string that Claude Code should send for it.